A café owner in Glasgow is handling a dispute with a contractor by himself and has no one qualified to call. Where should he start looking?

When a user tells the litigation-legal plugin's `cold-start-interview` skill (GitHub repository anthropics/claude-for-legal) that they are a non-lawyer without regular attorney access, the skill has Claude add a pointer. It says the professional regulator's referral service is the fastest starting point for finding a licensed attorney, solicitor, barrister or other authorised legal professional. The bodies it names are the state bar in the US, the SRA or Bar Standards Board in England & Wales, the Law Society in Scotland, Northern Ireland, Ireland, Canada or Australia, or the equivalent in the user's jurisdiction. For the café owner, that means the Law Society in Scotland. The skill notes that many offer free or low-cost initial consultations.